**Q: Claude Code is up to date, but `claude plugin eval` exits 1 with "`plugin eval` is currently unavailable". Which setting or flag re-enables it?**

None does. The message means Anthropic has switched the command off server-side, and nothing on your machine turns it back on. Both `claude plugin eval` and `claude plugin eval init` can exit with it before doing anything.

If you see it on a current build, try again later after another update:

```bash
claude update
```

This differs from "`plugin eval` is currently in early access". That message means the build is older than v2.1.269, the first version where the command is generally available, and updating then rerunning in a fresh session addresses it.